Dmitri, a contractor setting up a second trace export for an Anthropic organization, wants to reuse the request headers from the first one. He hopes to read the existing values through Terraform and copy them over.

He can get the names but not the values. In Anthropic's Terraform provider, the `anthropic_telemetry_destination` data source reads an OpenTelemetry destination, including which request headers are sent with every delivery to it. Its `header_names` attribute is a list of strings containing only the names of the registered headers. Header values are write-only and are never returned.

```hcl
output "headers_in_use" {
  value = data.anthropic_telemetry_destination.first.header_names
}
```

This output tells Dmitri which headers the first destination sends. The values have to come from somewhere other than the data source.